For a community swimming pool's booking app, a developer wants answers about lane hours and class rules to come back with the supporting passage attached. She has been hunting through the request settings, next to the model name and token limit, for one switch that turns this on.

The feature is citations in the Claude API, and the C# SDK enables them per document. The setting goes on the content block itself. Every `DocumentBlockParam` that should be citable gets `Citations = new CitationsConfigParam { Enabled = true }`. A `SearchResultBlockParam`, which carries one search hit, takes the same setting, and the shorter target-typed `new() { Enabled = true }` works for it.

```csharp
Content = new List<ContentBlockParam>
{
    new DocumentBlockParam
    {
        Source = new PlainTextSource("Lap lanes open at 6 a.m."),
        Title = "Pool Hours",
        Citations = new CitationsConfigParam { Enabled = true },
    },
    new SearchResultBlockParam
    {
        Source = "https://pool.example.com/classes",
        Title = "Class Rules",
        Content = [new() { Text = "Swim caps are required in classes." }],
        Citations = new() { Enabled = true },
    },
    new TextBlockParam { Text = "When do lanes open, and do I need a cap?" },
},
```